**When link handlers are managed centrally**

Ruth administers the computers in a university lab, where her team decides separately which applications may open custom link types. She notices that Claude Code adds its own link type to the operating system, and she has been removing the entry manually.

That entry is the `claude-cli://` protocol handler. It supports deep links, which let external tools open a Claude Code session with a pre-filled prompt. The setting `disableDeepLinkRegistration` stops Claude Code from registering the handler with the operating system, and it is meant for environments like Ruth's, where protocol handler registration is restricted or managed separately.

```json
{
  "disableDeepLinkRegistration": "disable"
}
```

The value is the string `"disable"`. Any Claude Code settings file accepts the key, including the managed settings her organization deploys. Left unset, Claude Code registers the handler.